A mobile developer exports a deployment token in her shell every day and keeps a login file for an internal tool in her home folder. She assumed that confining Claude Code's shell commands hid both.

With Bash sandboxing, Claude Code v2.1.341 and later hide common credential locations from sandboxed commands by default. That default has gaps: sandboxed commands can read her other credential files, and they can see secrets she exported as environment variables.

To limit that access, she uses the `sandbox.credentials` setting in `~/.claude/settings.json` and denies each file, folder, and variable there. Files and folders go in its `files` list and variables in its `envVars` list, each with `"mode": "deny"`. If she also wants Claude's Read tool blocked, she adds a `Read` deny rule.